After switching to certificate-based login with the identity provider, an on-call operations engineer finds that the Claude apps gateway won't start. The private key came from an older project and is protected by a passphrase.

The key is a cause she can check right away. Certificate client authentication, enabled with `oidc.token_endpoint_auth_method: private_key_jwt` on Claude Code v2.1.284 or later on the gateway server, sets firm conditions for the private key:

- It is an RSA key.
- It is unencrypted.
- It has at least 2048 bits.
- It is in PKCS#8 or PKCS#1 PEM form.

The gateway refuses to start with any key that doesn't meet these conditions, and an encrypted key fails the second one. She creates a new unencrypted RSA key of 2048 bits with a certificate for it, uploads the certificate to the identity provider, loads both through the `client_assertion` block in `gateway.yaml`, and restarts.